A junior associate at a venture fund has a week of funding rounds sorted and needs them on one slide for Monday's partner meeting. She worries that the result will be a dense block of sentences that nobody reads.

The funding-digest skill in the S&P Global partner-built plugin, in the anthropics/financial-services repository, handles this in Step 7. It tells Claude to read two files before creating anything: `/mnt/skills/public/pptx/SKILL.md` and `/mnt/skills/public/pptx/pptxgenjs.md`. Claude then builds a single-slide PowerPoint with `pptxgenjs`.

The skill sets the target as information-dense but visually clean. In its words, the slide should read as an "executive dashboard" and not a "wall of text." The associate gets one slide, not a deck, with the numbers and deals arranged for quick reading.